**Q: A colleague told me that Anthropic's legal plugin can't start on a vendor's legal question unless there's a contract to point to. Is that right?**

No. For a vendor legal question, the `/legal-response` skill in Anthropic's Legal Productivity Plugin lists the reference agreement as something to gather "if applicable," so the list allows for questions where no agreement applies. The skill tells Claude to ask for four details: the vendor name, the reference agreement (if applicable), the specific question being addressed, and the relevant contract provisions. The inquiry type is `vendor` or `vendor-question`:

```
/legal-response vendor
```

Those details fill in the response template. The resulting draft is not legal advice, and the skill says qualified legal professionals should review it before it is sent.